`unpkg.com`, `esm.sh`, `cdn.jsdelivr.net`, `cdnjs.cloudflare.com`, `fonts.gstatic.com`, and `fonts.googleapis.com` supply libraries, maps, and fonts to one optional feature of Claude Desktop on third-party (3P). The loading happens in version 20.3155.0 or later, and only where the `allowedEgressHosts` key permits those sites. Since the corporate perimeter firewall can still block a permitted site, it needs rules for all six hosts. The feature that loads these resources is Drawings.